A freelance writer made a headline generator in a Claude chat months ago and no longer wants older tools like it to call Claude. She's unsure where the control is, or whether it covers what she builds now.

It depends on the artifact's age. Legacy artifacts are those made in a chat before September 16, 2026; they keep working, but new ones can't be made. For these, she can turn off the ability to call Claude with the AI-powered artifacts setting in Settings > Capabilities. In the updated Settings layout, the same setting is named "Artifacts that use Claude." New artifacts handle it differently: each one asks her for permission the first time it wants to use Claude, so for a tool she builds today, she decides when that request appears.